# Worked Example: Clearing Unanswered Messages with Lead Follow-Up for GoHighLevel

This example follows one user through four skills of Lead Follow-Up for GoHighLevel, MakeBox's plugin in the Claude marketplace. A skill is a named part of the plugin that handles one kind of task, and a lead is a prospective customer in GoHighLevel.

**Step 1: find who is waiting.** The user asks, "Who did I forget to answer?" Questions about who is waiting or about unanswered messages are what `find-waiting-leads` is meant for. It finds the GoHighLevel leads who are waiting for an answer and gives each one's last message and how long they have waited.

**Step 2: write and approve.** Next comes the request, "Follow up with these leads." The `write-follow-ups` skill writes a reply or follow-up as an SMS or email, for one recipient or many. It shows the text for approval first. After that it sends from GoHighLevel and checks delivery.

**Step 3: plan the next contact.** The user then wants another follow-up planned for some of the same leads. With `set-follow-up-reminders`, each reminder is added as a task on the GoHighLevel contact, with a clear title, date and time. The skill is intended for planning the next follow-up with one or more leads so that none is forgotten.

**Step 4: look at the outcome.** Later the user asks, "Did they reply?" The `check-follow-up-results` skill shows which follow-up messages were delivered, which failed and who wrote back. It also suits the questions "Was my SMS delivered?" and "How did the follow-ups go?"